Freezing persistent memory against new writes while keeping it open for inspection and cleanup is possible in Claude Managed Agents (beta). In that state, API calls can go on reading, deleting and redacting, but writes are refused and no new session can attach the memory store. The state cannot be reversed. It is called archived, and a store enters it through ArchiveMemoryStore:

```
POST /v1/memory_stores/{memory_store_id}/archive
```